**Explaining a safety flag**

Once the `safety_flagged` boolean on a downtime record has been set, the record also has to say why. For a flagged stoppage, it identifies the trigger that applies and gives the evidence, drawing on the list under "What counts as a safety implication" in the SKILL.md of `breakdown-diagnosis`. For a false flag, the wording is "none of the safety triggers shown". The claude-for-manufacturing plugin's downtime record contract puts this explanation in the field `safety_reason`.